**`Plugins.Versions.Get` in the Anthropic Go SDK (beta)**

`client.Beta.Organization.Plugins.Versions.Get` retrieves one version of an organization plugin. This beta method of the Anthropic Go SDK calls GET /v1/organizations/plugins/{plugin_id}/versions/{version} and returns `*anthropic.BetaPluginVersion` with an error. Its arguments are a context, a string and `anthropic.BetaOrganizationPluginVersionGetParams`. That string is the version. Passing the plugin ID in that position is a mistake, even though `Versions.New` and `Versions.List` take the plugin ID there.

```go
// params: anthropic.BetaOrganizationPluginVersionGetParams
v, err := client.Beta.Organization.Plugins.Versions.Get(ctx, version, params)
```